A theater stage manager is curious about what Claude could change in her production boards. Cards and checklists seem likely, but she also wonders about the crew members and the shared space that holds the boards.

The Trello connector for Claude has six write tools in its Claude marketplace listing:

```
trelloWriteBoard
trelloWriteCard
trelloWriteChecklist
trelloWriteInbox
trelloWriteList
trelloWritePlanner
```

Each has a matching read tool, for example trelloReadBoard for trelloWriteBoard. Two kinds of item appear only on the read side. Members have trelloReadMember and workspaces have trelloReadWorkspace, but the listing shows no write tool for either. For her, the listed write tools cover boards, cards, checklists, the Inbox, lists and the Planner, while members and workspaces have read tools alone.